**Reading, changing or removing one service account in a workspace**

When the target is one specific service account in one specific workspace, the HTTP path carries both IDs: `/v1/organizations/workspaces/{workspace_id}/service_accounts/{service_account_id}`. Taking the account out of the workspace is a `DELETE` that produces `ServiceAccountRemoveResponse`. Reading it (`GET`) or changing it (`POST`) produces `ServiceAccountWorkspaceMember`. In the Anthropic Rust SDK these operations are named `remove`, `retrieve` and `update`, they accept `ServiceAccountRemoveParams`, `ServiceAccountRetrieveParams` and `ServiceAccountUpdateParams` respectively, and they live on `client.organization().workspaces().service_accounts()`.

```rust
// params: ServiceAccountRemoveParams -> ServiceAccountRemoveResponse
client.organization().workspaces().service_accounts().remove(params).await;
```